**Four folders in my customer's EFS bucket policy start with `review-`. What's each one for, and can Anthropic read them all?**

Anthropic's review role can read two of the four. In an Enterprise Frontier Safeguards (EFS) customer-held Amazon S3 bucket, review files are divided by prefix:

- `review-cases/` holds review cases, which the role writes, reads and lists.
- `review-summaries/` holds summaries. The role writes them but has no `s3:GetObject` there.
- `review-notices/` holds notices, also written by the role without `s3:GetObject`.
- `review-responses/` holds the customer's responses. The role may read and list these, and it can never write, change or delete them.

The role in question is the IAM role `anthropic-efs-${RoleDigest}-review`, which the CloudFormation setup template creates in the customer's AWS account.